Ravi supports developers at a logistics company. One of them put a variable in the `env` block of their Claude Code settings, but the session behaves as if the value was never read. Ravi has been comparing shell profiles and launch scripts by hand to find out why.

Claude Code's debug logs can answer the question. A variable in the settings `env` is ignored when the environment that launched the session already sets it, and Claude Code 2.1.281 (September 23, 2026) improved the debug logs to name the variables ignored for that reason. Ravi first confirms with `claude --version` that the developer runs 2.1.281 or later, then looks in the debug logs for the variable's name. If it is named there as ignored, the value in effect came from the launch environment, and that is where he looks next.